**`service_url` and `oauth_redirect_uri` outputs of the Claude Gateway module**

`service_url` and `oauth_redirect_uri` are outputs of the Claude Gateway Terraform module for Cloud Run, read after deployment with `terraform output`:

```bash
terraform output service_url
terraform output oauth_redirect_uri
```

Two follow-up steps remain once the values are known. The redirect URI is registered on the Google OAuth client, and the `public_url` setting in `../gateway.yaml`, the gateway's configuration file, is checked to make sure it matches the host.